"Claude with Google Cloud's Vertex AI" is a course on Claude Academy, which is found at academy.claude.com. The course teaches how to access Claude through Vertex AI and how to build with it there. Its first module includes a lesson titled "Vertex AI Setup," placed between "Accessing the API" and "Making a request." Later modules move on to subjects such as prompt evaluation, tool use and agents.